The Semrush plugin for Claude provides 14 tools, which its Claude marketplace listing gives in this order:

```
execute_report
get_report_schema
audience_research
backlinks_research
competitors_research
domain_overview
keyword_research
organic_research
paid_search_research
position_tracking
projects
shopping_research
site_audit
traffic_overview
```

Seven of the names end in `_research`, two end in `_overview` and two contain the word `report`. The remaining three are `position_tracking`, `projects` and `site_audit`.